The `allow_package_managers` setting of a `limited` Claude Managed Agents (beta) environment lets sandbox code reach the package manager hosts. Java and PHP spell it `allowPackageManagers`; C# and Go use `AllowPackageManagers`. Those hosts cover every repository and path on `github.com`, `gitlab.com`, and `bitbucket.org`, places where anyone can publish and sandbox code can upload files. The recommended value is `false`. An environment whose `packages` setting lists packages is the exception, as it requires `true`. For installs during a run, add only the needed registry hosts to `allowed_hosts`.